Silence from `auth.claude.com` and a rejection from it call for different moves while you link a customer in Linked billing (beta). If the code exchange times out, resubmit the identical authorization code one more time. If you sent an incorrect PKCE verifier or redirect URI, the code is spent and you need a fresh approval from the customer. That rejection arrives as `invalid_grant`, the same error you get for an expired or previously used code.